**Worked example: a support channel before and after Claude Tag read-only mode**

A Claude Enterprise organization manages Claude Tag with Terraform configuration that calls the beta Claude Tag API. The configuration turns Claude off in a Slack support channel.

**Mode off.** Priya, an administrator, turns Claude on for that channel in claude.ai. Her change is accepted, and Claude remains on until the pipeline sets the value once more.

**Enabling the mode.** The team asks Tomas, an organization owner, to enable read-only mode, which limits manual changes in claude.ai and Slack. He opens Claude Tag's **Slack** page in claude.ai, selects the **Advanced** tab (https://claude.ai/admin-settings/claude-tag/channels/slack?scopeTab=advanced), and turns on **API / Terraform read-only mode**.

**Mode on.** Priya attempts several things over the following week:

| Attempt | Outcome |
|---|---|
| Turn Claude on in the support channel in claude.ai | Refused |
| Remove the channel in claude.ai's administrative settings | Refused |
| Set up a new channel in those settings | Refused |
| Disconnect a Slack workspace in claude.ai | Refused |
| Edit what a Claude Tag Bundle holds | Allowed |

The last row is one of the mode's exceptions. A Bundle gives Claude access to things such as repositories, and its contents stay editable by people.

**The workspace.** The team does need that workspace disconnected, and the API has no endpoint for it. Tomas turns the mode off so the disconnection can happen in claude.ai. The mode refuses nothing during that interval, which ends when he turns it back on.